**Running runs and idle runs affect session status differently**

A dynamic workflow run in Claude Managed Agents (beta) can be open in a running or an idle state. A running run pins the session to `running`, even in moments when none of its threads is working. The single `session.status_idle` possible then carries `requires_action`, sent when no thread works and one waits on the client. An idle run has no such hold. Once all open runs are idle, at the budget (`budget_reached`) or following an interrupt, the session can report `idle` with those runs still open.